Priya runs a small open-source project whose contributors talk almost entirely in a chat server. She uses Claude Code for her development work and wonders whether the tool can be connected to the place where her community already messages, without opening that connection to everyone.

The Claude plugin marketplace lists a plugin named Discord that addresses this. Its listing describes it as a "Discord channel for Claude Code" and as a messaging bridge, meaning a link that carries messages between Discord and Claude Code. Access control is built into the plugin, which answers Priya's second concern.

The listing is at claude.com/marketplace/plugins/discord, where it includes a link to view the plugin's source. To manage the plugin's access control, Priya would use the `/discord:access` command, which covers pairing, allowlists, and policy.